**SPIRE registration entries for Claude API workloads**

A SPIRE registration entry maps a workload's runtime selectors, such as its Kubernetes namespace and service account, to a SPIFFE ID, a URI of the form `spiffe://<trust-domain>/<path>`. Each workload that calls the Claude API through Workload Identity Federation with SPIRE needs one. The resulting SPIFFE ID is used in the `subject_prefix` of the Anthropic federation rule. For an already registered workload, note the existing ID; otherwise, register it.